# Errors that call for a correction: `400`, `401` and `403` in the Claude Tag API

The Claude Tag API, a beta for Claude Enterprise organizations, reports failures in the standard Claude API error shape. One HTTP status can have several causes, so a response can also hold `error.details.error_code`, which identifies the cause. When no code is present, the status is the guide. Developers who call the API through an SDK or the `ant` CLI should install the latest version first.

A `401` concerns authentication. The API expects an Enterprise Admin API key in the `x-api-key` header, and this status means that the header is absent or that the key isn't recognized.

A `403` with an error code traces back to the kind of key, the key's scopes, or a change that the organization can't make. Without a code, there are two causes to check. The request may have come from a Claude sandbox with restricted network access, and the remedy is to send it from outside the sandbox. The other cause is a customer-managed encryption key (CMEK). For an organization that uses one, any request for the repositories, plugins, credentials or domain entries of a Claude Tag Bundle can return `403`, and reads are included. The Anthropic account team can say which restrictions on Bundle changes apply.

A `400` without a code means that the input is invalid, or that the operation doesn't apply to the channel, workspace, Bundle or organization in question. The message names what to correct. Three examples of invalid input in a Bundle request are a repository entry that matches none of the accepted forms, an unknown field in a plugins request, and an added plugin entry that isn't a plugin ID.